Linked billing (beta) is set up from inside the third-party app by an Admin or Billing member of a Claude Console organization:

1. Click the app's button to link your Claude organization.
2. Sign in to Claude and, if you have several organizations, pick one.
3. Set a monthly spend limit or select "Continue without a limit." An app still in testing requires a limit of $50 or less.
4. Review the approval screen.
5. Select "Link and authorize."

You then return to the app. The organization's Admin and Billing members usually receive an email confirming the link.